# The collaboration paradox

"The collaboration paradox" is the name that Anthropic's 2026 Agentic Coding Trends Report gives to a pattern found in Anthropic's internal studies. Engineers reported using AI in roughly 60% of their work and achieving significant productivity gains. The same engineers reported that they could "fully delegate" only a small fraction of their tasks. The report holds that the contradiction is only apparent, because effective AI collaboration requires active human participation.

Engineers described building up intuitions about delegation over time. Historically they tended to hand over two kinds of work. One was easily verifiable work, where they "can relatively easily sniff-check on correctness." The other was low-stakes work, such as a quick script to track down a bug. The more conceptually difficult or design-dependent a task was, the more likely an engineer was to keep it or to work through it together with AI. The report cautions that this pattern is shifting quickly as models improve.

From these findings the report concludes that the human role remains central even as AI capabilities expand. What changes is the activity, which moves from writing code to reviewing, directing and validating AI-generated code. One Anthropic engineer described it this way: "I'm primarily using AI in cases where I know what the answer should be or should look like. I developed that ability by doing software engineering 'the hard way.'"

A second pattern appears under the heading "Everyone becomes more full-stack." People use AI to augment their core expertise while expanding into adjacent domains. Security teams analyze unfamiliar code, research teams build frontend visualizations of their data, and non-technical employees debug network issues or perform data analysis. The report says this expansion challenges the long-held assumption that serious development can happen only in an IDE, or that only professional engineers with specialized tools can solve problems with code.